**Q: What's the frontend call order for authorizing inside the Zoom client?**

In the In-Client OAuth example from the partner-built Zoom plugin in Anthropic's knowledge-work-plugins repository, the frontend starts the exchange by calling `GET /api/auth/challenge` on the app's backend, which returns `{ codeChallenge, state }`. It passes both values to the Zoom Apps SDK, and Zoom shows the user an "Authorize" popup:

```javascript
const challengeResponse = await fetch('/api/auth/challenge');
const { codeChallenge, state } = await challengeResponse.json();

await zoomSdk.authorize({ codeChallenge, state });
```

When the user clicks "Allow", the `onAuthorized` event fires with `{ code, state }`. The frontend then sends those two values to `POST /api/auth/token`, where the backend validates the state and exchanges the code and its stored PKCE verifier for an access token.